**Pre-flight checks before declaring custom tools**

*About to push a batch of custom tool definitions to an agent. What gets one refused?*

The Managed Agents API (beta, header `managed-agents-2026-04-01`) holds each `custom` tool, meaning a tool that your own code runs, to these rules:

- `name` is unique within the agent, uses 1–128 letters, digits, underscores or hyphens, differs from built-in tools such as `bash`, and avoids the `mcp__` and `ant__` prefixes.
- `description` is present and non-empty.
- `input_schema` has no reference keyword such as `$ref` anywhere and no top-level `oneOf`, `anyOf` or `allOf`. Its property names use 1–64 letters, digits, underscores, dots or hyphens.

One limit applies to the agent as a whole: its `tools` array holds at most 256 entries. Rename, trim or inline whatever breaks a rule.